**Over time two setup tokens were created for our Claude Enterprise MCP tunnel. Is one round of cleanup enough, and why is there a fingerprint comparison at all?**

Do the cleanup once for each token: an Owner revokes it under **Setup tokens** if it's still unrevoked, you print the certificate authority (CA) fingerprint of each install of the tunnel, and the Owner compares those fingerprints with **Certificates** on the tunnel's page in claude.ai.

The comparison exists because revocation doesn't remove a CA that the token added. Such a CA stays on the tunnel, and matching the list against your installs is how you notice one that nobody can account for. A tunnel that never had a setup token created skips these steps.